**Q: I manage a small team and review season always sneaks up on me. What could my reports and I actually get done with Lattice inside Claude?**

According to Lattice's listing on the Claude marketplace, Lattice MCP, which connects Lattice's performance-management context into Claude, has uses for both sides. Employees can submit their updates. Managers like you can draft what Lattice describes as stronger reviews, and can prepare for people conversations. The listing says all of this happens "without leaving the conversation," meaning the work is done in the Claude conversation itself. The claim about stronger reviews is Lattice's own description of the plugin's benefit.